GitHub CLI Health Check, a Claude marketplace plugin, runs its daily check of the GitHub CLI (`gh`) in two ways. The first is a Claude Code cloud Routine, which has native `gh` access. The second is a Cowork scheduled task that goes through Desktop Commander and uses the `gh` on the Mac host. According to the plugin's listing, the arrangement is "redundant on purpose so either path catches a failure in the other."